A Claude Managed Agents client can learn that a thinking block has begun, but the event deltas preview (beta) does not give it the thinking text. It receives one `event_start` and no incremental `event_delta` events, and the buffered event that ends the preview marks progress without carrying any thinking content. This is the behavior of previews requested with `agent.thinking` in the stream's `event_deltas[]` query parameter.